# How to Write a WebFetch Domain Rule in Claude Code

WebFetch is the tool Claude uses to fetch web pages. A permission rule narrows it to particular hosts with a `domain:` prefix, which Claude Code compares with the hostname of the requested URL.

**1. Start with the exact host.** `WebFetch(domain:example.com)` matches `example.com` and nothing else. Letter case doesn't matter, and a trailing `.` is stripped from both rule and hostname, so `example.com.` counts as `example.com`.

**2. Add subdomains with a second rule.** A leading `*.` covers subdomains at any depth: `WebFetch(domain:*.example.com)` matches `api.example.com` and `a.b.example.com`. It doesn't match `example.com` itself, so a site and its subdomains need both rules:

```json
{
  "permissions": {
    "allow": [
      "WebFetch(domain:example.com)",
      "WebFetch(domain:*.example.com)"
    ]
  }
}
```

**3. Know how far other wildcards stretch.** Unless it is a leading `*.` or a bare `*`, the wildcard covers only the text between two dots. `WebFetch(domain:example.*)` matches `example.org`. It rejects `example.evil.com`, since `*` would have to stand for `evil.com`, which contains a dot.

**4. Check your version.** Wildcards in `WebFetch` rules match fetches only in Claude Code v2.1.172 or later.

**5. Consider the sandbox.** A `domain:` rule in your settings also adds its domain to the sandbox's allowed or denied domain list, which governs the hosts that sandboxed commands can reach. A bare `WebFetch` rule, the tool name without a `domain:` part, has no such effect. This is why `WebFetch` and `WebFetch(domain:*)` aren't interchangeable, even though each covers every URL.